Administrators can allow or block Claude Code plugin marketplaces by regular expression, and the test runs before Claude Code fetches anything from the source being checked. Matching on a host uses `hostPattern`, and matching on a path uses `pathPattern`. Both belong to a small group of values, along with `skills-dir` and `owner/*` as a `repo`, that work nowhere except the `strictKnownMarketplaces` allowlist and the `blockedMarketplaces` blocklist. In `extraKnownMarketplaces`, a `hostPattern` or `pathPattern` source fails to load with `Unsupported marketplace source type`.